**Questions and answers: Shahboz Ibragimov's lessons for agent builders**

Shahboz Ibragimov, a business development representative at Anthropic Japan, runs a fleet of scheduled sales agents named the Nakama on Claude Managed Agents. These answers reflect his October 16, 2026 post.

*Does every task need a carefully written prompt?*
He says no. His method is to describe the job once, let Claude produce a draft, fix that draft and let Claude keep the fix.

*If the prompt is not the main thing, what is?*
In his words, "The knowledge base matters more than the prompt." Every correction and past interaction is saved where all the agents can read and write it, so Claude gets its context from there and not from a longer prompt.

*How long did it take for drafts to match his voice?*
It took a few hundred rounds of drafting, fixing and saving, which he described as cheap.

*Where did he hold back too long?*
Early on he updated the knowledge base himself and edited each agent's instructions by hand, because he assumed those tasks needed him. Once delegated, both worked fine. The agents began writing what they learned into the knowledge base, and a coordinator agent took over changing the other agents' instructions whenever he asked in plain English. He judged that he had been too cautious, and his advice was "Give Claude more room, sooner."

*What goes wrong with scheduled agents?*
They run daily, watched or not, so by his account waste accumulates in both cost and reliability. Among the most common mistakes he named three: adding to existing instructions instead of updating them, handing agents more context than their tasks need, and putting every job on the biggest model at the highest effort level, the setting for how long a model thinks before answering.